Stage managers at a community theater query their cue sheets through an app: "when does the fog start?" Cue lines look like "LX 14 go, SND 6 standby" and rarely form sentences. Sent as ordinary text, the sheet yields references that do not line up with individual cues.

For Claude API citations on the Messages API, the document type decides how text is divided. The API chunks plain text and PDF documents into sentences automatically. A custom content document, whose `source` holds a list of text blocks, gets no additional chunking. It is the type meant for lists, transcripts, special formatting and more granular citations.

```json
{
  "type": "document",
  "source": {"type": "content", "content": [
    {"type": "text", "text": "LX 14 go, SND 6 standby"},
    {"type": "text", "text": "Fog on, LX 15 go"}
  ]},
  "title": "Act 1 cues",
  "citations": {"enabled": true}
}
```

The director's prose notes can stay plain text, where sentence chunking suits the material.